For a meetup talk about a backyard astronomy planner, a developer prepares a slide on how the agent reasons after each sky-conditions lookup. One column lists the basic facts of each Claude feature used, and the data retention cell is still empty.

The feature is interleaved thinking, in which Claude can think between tool calls. It is part of adaptive thinking, on by default in the Messages API and always on in Managed Agents. Its retention status has two parts: interleaved thinking is eligible for zero data retention (ZDR), and restrictions apply to Covered Models.

An accurate cell therefore reads "ZDR eligible; restrictions apply to Covered Models". A bare "yes" would drop the exception. To state the status for one particular model, such as the planner's Claude Opus 5.6, the developer first checks whether it is a Covered Model.